The logs of a genealogy site running Claude Mythos 5.1 filled up with one line:

```
tool_choice: type "tool" and "any" are not supported for this model.
```

This Claude API error is a 400. It means the request forced tool use, through a `tool_choice` of `{"type": "any"}` or `{"type": "tool", "name": ...}`, on a model that rejects forcing, as Claude Mythos 5.1 does.

There are two fixes. Where the site really needs its archive searched, it sends `{"type": "auto"}` and states the expectation in the prompt: "Use the search_census tool to answer." Since `auto` does not guarantee a call, the code checks for one and retries if it is absent. Where the forced call only existed to get names and birth years back as JSON, the site switches to structured outputs, set with `output_config.format`.